At a property insurer, a Java developer sketches a background timer that would poke the Claude API now and then, because the office network seems to cut connections that stay quiet while Claude drafts long claim summaries.

The Anthropic Java SDK already does this work. It periodically pings the Claude API to keep the connection alive, which lessens the effect of networks that close idle connections after a period of time. The timer can be left unwritten.

Those pings reduce the impact of such networks, and they don't remove it. A request with a large `maxTokens` value (the limit on response length) sent without streaming can still fail or time out with no response from Anthropic, so that combination should be avoided. For the long claim summaries, streaming, where the response is delivered in parts, is the option to consider.